**Checking session and weekly limits behind a gateway**

Someone who signs in to a gateway inside Claude Desktop, on a third-party deployment, could look up session and weekly usage limits under Settings > Usage from v4.23118.0, released 2026-11-05, provided the gateway reported them. The figures appeared on a card titled "Your usage limits". Anyone looking for spend limits would not find them on that card.